# Questions about what outlives an on-demand compaction summary

The Claude API's on-demand compaction (beta `compact-2026-09-04`) condenses the messages of an earlier request into one signed `compaction` block. The request that first swaps those messages for the block is said to adopt it.

**The agent kept working while the summary was written. Are those turns lost?**
No. Every message added after the compaction request went out remains in the history with its `thinking` blocks. Under preserved thinking, where the API checks each replayed thinking block against the conversation before it, that thinking still verifies.

**Do my mid-conversation instructions still apply?**
They don't if they were inside the summarized range. Text in a `role: "system"` message there loses its effect at adoption, and you must declare it again.

**What about tools added or withdrawn along the way?**
`tool_addition` and `tool_removal` blocks in the summarized range lapse too, unless the block has a `tool_changes` field. That field records the net tool changes of the summarized messages, and it is written when the compaction request also carried the `inline-tools-2026-09-15` beta header. Return such a block unmodified, put that header on each request that includes it, and re-declare no tool change. When the field is absent, the block carries no tool changes and you restate them yourself.

**One summarized message set its own effort level. Does it persist?**
A per-message effort level from the summarized range is not carried over. Turns fall back to the request's top-level `output_config.effort`, or to the model's default when that is unset, until some later message sets a level.